A frequent traveller who has not picked a destination yet wonders whether a booking assistant in Claude can do more than search fares, such as suggest places, keep her preferences, and let her update her details or card.

The LetsFG plugin lists tools for those areas alongside its flight and hotel tools. For destinations it has `explore_destinations` and `present_destinations`. For preferences it has `add_preference`, `get_preferences` and `remove_preference`. For the traveller's profile and account it has `get_traveller_profile`, `edit_my_details` and `change_payment_method`, and there is also `answer_booking_question`. The Claude marketplace listing gives these tool names without their parameters. LetsFG separately states that payment runs on letsfg.co, outside the chat.